**So my tutoring app asks Claude hard math questions, and the screen sits blank for a while. Anything nicer than a spinner that I could put there? And would it cost extra?**

Stream the Claude API response. With thinking in use, your app can display a summary of Claude's thinking as it arrives and then display the answer, so students see progress during the wait.

Showing it adds nothing to the bill. Writing the summary has no charge, and the bill is the same for every `display` value. You pay for the full thinking as output tokens whether it's shown or hidden.

One streaming detail affects usage tracking: `output_tokens_details`, which holds the `thinking_tokens` count, arrives only in the final `message_delta` event. Wait for that event before recording how much went to thinking.